**Worked example: checking a surprising figure in Claude Science**

Amara has had Claude run an analysis with Claude Science, and one cluster of points in the resulting figure looks wrong to her.

She opens the figure and selects **Details**, which gives the version, when the figure was made, the code behind it, and the packages that code used. Because the figure was made in the cloud, the data files behind it are listed too. Had it been made on her own computer or server, the list would show the files that the code names.

Next she selects **Notebook**, the book icon at the top of the chat, available once Claude has run code with Claude Science. It lays out the code step by step with results and figures. Nothing there can be edited or run, so she downloads it as a Jupyter notebook.

Back on the figure, she drags across the cluster, writes "How were these points calculated?" and selects **Queue**. She clicks an axis label, adds a second comment, and sends both together. For a single comment, **Send** would have delivered it at once. Her Team organization has **Artifacts** on, which comments require on Team and Enterprise plans.

To have Claude check its own work, she runs the Reviewer from the chat's activity panel. Auto-review is the alternative, though it draws down usage faster. In the new version of projects (beta), she would open the thread's menu, select **Claude Science** (or **More**), and choose **Notebook** or **Review**.

Claude can make mistakes, so Amara checks the values herself before relying on the figure.